# Division of labor: what you do and what the Claude API does when a conversation is compacted

Three approaches shrink a long Claude conversation by putting a summary where the older turns were. Two are beta features of the Claude API, in which Claude writes the summary on the server: compaction on demand and compaction at a token threshold. The third is a summarizer that you build yourself. Following one compaction through four stages shows where the work falls.

**Enabling it.** Compaction on demand takes the `compact-2026-09-04` beta header and the top-level `compaction` parameter. Threshold compaction has a different beta header, so the two are not enabled the same way. A self-built summarizer involves neither a header nor a parameter, since it lives in your code.

**Picking the moment.** With the on-demand kind, you choose by sending a request. With the threshold kind, you set a trigger, and the API acts when input tokens reach it. With your own summarizer, the timing is again yours.

**Producing the summary.** The threshold kind asks for a single parameter on your ordinary requests. The on-demand kind asks for a loop that requests the summary and swaps it in. A homemade summarizer requires the summarization call, the prompt for that call, and the rewriting of the history.

**Continuing afterward.** The two server-side kinds treat `messages` differently, as this outline shows:

```text
On demand:  messages = returned compaction block, then whatever follows
            (the summarized messages are removed by you)

Threshold:  messages = existing history, with the response appended as usual
            (the API drops what came before the block)
```

The compaction block is the returned block that holds the summary. After an on-demand compaction it must come first in `messages`, in place of the messages it summarizes.